Two more points of accuracy is the goal for a grocery-delivery service's Claude-powered substitution picker. The developer ran the unchanged app through a small trial several times, and the score wandered between 78% and 84%.

That wandering is the noise floor: how far an eval's score moves when nothing about the app has changed. The Claude API skill's eval-building workflow makes it part of the minimum audit before the first paid call. The pilot run's noise floor is placed next to the size of the change that the developer hopes to see.

Written side by side, the figures here are a six-point swing and a two-point target. A gain that small could not be told apart from ordinary variation, so the developer raises it as an audit finding before paying for the full run.